How long a caller can wait helps decide among three Claude Platform savings that leave quality intact. If results within 24 hours are acceptable, half the cost disappears through the Batch API. If responses should get quicker, two options showed that in Anthropic's tests. Fewer tool rounds and a 14% saving on both model upgrades tested, plus a quality gain on one, came from auditing prompts against the current model. A 39% cut in output tokens, worth about 13% of cost, came from asking for shorter answers.